While testing a math assistant for lab technicians, Ingrid prints Claude's first reply and wonders whether anything in it shows why Claude chose her function, or whether it checked that it had enough information.

The recorded output of the Claude Cookbook calculator tool recipe (April 3, 2024, Claude API with the Python SDK, code set to `claude-opus-4-1`) showed such reasoning. For "What is 15910385 divided by 193053?", a `text` block preceded the `tool_use` block that requested the call, and it held reasoning inside `<thinking>` tags. There Claude called the calculator "the appropriate tool to answer this request, since it can perform basic arithmetic operations like division," noted that it required a single parameter, `expression`, and confirmed that the user had provided the full expression before proceeding. Ingrid can inspect the blocks the way the recipe does:

```python
print(f"Stop Reason: {message.stop_reason}")
print(f"Content: {message.content}")
```